**A failed request versus no alerts**

The example MCP (Model Context Protocol) weather server treats two outcomes differently. When the National Weather Service request brings back no data at all, the tool throws an `Error` reading ``Unable to fetch alerts for ${stateCode}.``. When the request succeeds and nothing is active, the result is an ordinary empty list. In both cases the URL is `${NWS_API_BASE}/alerts/active/area/${stateCode}`, where `NWS_API_BASE` is `https://api.weather.gov` and the state code is first converted to uppercase:

```typescript
const stateCode = state.toUpperCase();
```

This logic is the handler of `get_alerts` in the TypeScript MCP SDK version (2.0.0 or higher).